A Claude Managed Agents session that goes idle just after the agent tries a tool may be waiting for permission. The client can tell from the tool-use event itself, whether it is `agent.tool_use`, `agent.mcp_tool_use` or `agent.custom_tool_use`: its `evaluated_permission` equals `'ask'`. With async tools the session may never idle, since just that one call is held. Either way, the decision goes back to the session as `user.tool_confirmation`.